After an hour searching the library for a ready-made "ask the manager" hook, the developer of a bakery's ordering assistant is stuck. She also needs somewhere to put the code that checks flour stock when the agent requests it.

Both pieces are hers to write. A C# client for Claude Managed Agents (beta) supplies its own approval function and its own runner for custom tools, the tools that the application executes. The two take the same arguments: the tool's name, and its input as an `IReadOnlyDictionary<string, JsonElement>`.

```csharp
bool Approve(string name, IReadOnlyDictionary<string, JsonElement> input) => false; // ask a person or apply your rule
string RunCustomTool(string name, IReadOnlyDictionary<string, JsonElement> input) => "12 sacks"; // your lookup
```

The event loop calls them as `Approve(call.Name, call.Input)` and `RunCustomTool(call.Name, call.Input)`. `Approve` should deny when nobody is watching the run, and it must never allow every paused call.